Inside a crossword-hint widget there is room for one line of text and no place to show reasoning. The developer keeps thinking enabled on his Claude API requests because the clues are tricky, and his code discards any thinking output that streams in before the hint.

Setting the `display` field on the thinking configuration so that nothing readable streams during thinking matches this design, and it can make the final text start sooner. The limit is important: Claude's thinking still runs in full, and only the text that follows it can begin earlier. Hiding the thinking is therefore different from turning thinking off, which is a tradeoff that can cost capability. The exact `display` values and defaults depend on the model. He should compare time to first text and time to finish before and after, and run his eval on hint quality.